**The question behind an AI rollout**

"What would our employees work on if the routine took care of itself?" According to Melissa Dunham, Senior Director of Information Technology, that question sat at the center of her company's AI program. Skilled staff had been losing significant hours to policy navigation, information synthesis, drafting communications and writing documentation, and leaders preferred a governed, deliberate effort to uneven, organic adoption. The company was Jamf, which manages and secures Apple devices, and Anthropic's case study describes how it answered with Claude Enterprise.